**`startShareScreen` with the `audio` option (Zoom Video SDK for Web)**

`stream.startShareScreen` starts a screen share in the Zoom Video SDK for Web, and its `audio: true` option sends system or tab audio along with the shared screen. The `stream` object is the media stream returned by `client.getMediaStream()`, and the first argument is the canvas that renders the share preview. Browsers require a user gesture before audio can be shared, according to the screen-share guide in the partner-built Zoom plugin (anthropics/knowledge-work-plugins).

```javascript
const stream = client.getMediaStream();

await stream.startShareScreen(canvas, {
  audio: true,
});
```